Priya manages a small design studio whose staff spend the day in Slack. She wants colleagues to ask an AI assistant a question by tagging it in a channel and to see the answer under their message, without switching to another app.

The Slack × Claude Managed Agents quickstart does this. It lives at `managed-agents/slack` in the anthropics/claude-quickstarts GitHub repository. A user `@mention`s a Claude Managed Agent in Slack, and the reply arrives in-thread. Claude Managed Agents are agents that Anthropic runs for you, with server-side sessions, sandboxed tools and an event stream that your app consumes. The quickstart supplies the bridge between Slack and the agent.

To start the guided setup, Priya's developer runs:

```bash
cd managed-agents/slack
bun install
claude "walk me through setting this up"
```